A tailoring shop's order app switches to a "working on it" spinner the moment a customer submits a fabric choice. Occasionally the agent goes quiet straight away and the spinner misleads everyone.

The app is built on Claude Managed Agents (beta, header `managed-agents-2026-04-01`) with async tools, where the agent's scripts can make calls that wait on the developer's answer. Sending that answer, or a message, doesn't guarantee progress. An `exhausted` error from outside a model request, which is a `session.error` event whose `retry_status` has the type `exhausted`, can come while the server starts to run the thread again. This can happen on any thread, including right after the reply. The error is a stop, and the thread goes idle.

The app should read the next idle event. It has `requires_action` if a call still waits on the developer, or `retries_exhausted` if the answer covered the last waiting call.